At a property management company, a product manager named Dana asks whether the tenant app can adjust how people enter a Zoom call and how staff begin one. The app is written in React Native, and her developer wonders whether the Android-level switches can be reached from it.

The Android setup notes in the React Native Meeting SDK skill of the Zoom plugin speak to this. That plugin is a partner-built Claude plugin in the GitHub repository anthropics/knowledge-work-plugins. According to the notes, the React Native wrapper, the layer between the app and Zoom's native Meeting SDK, maps many `JoinMeetingOptions` and `StartMeetingOptions` flags.

The wording is "many", and the notes record it as an observed detail. Dana's developer can expect broad coverage of those two sets of flags, and looks up each one that she needs in the wrapper before promising it.